**Are Jupyter-style notebook edits counted with regular edits in Claude Code's acceptance stats, or separately?**

Separately. In the Claude Code Analytics API, each record's `tool_actions` object has four entries, one per Claude Code tool: `edit_tool` for Edit, `multi_edit_tool` for MultiEdit, `write_tool` for Write and `notebook_edit_tool` for NotebookEdit. Every entry holds two counts, `accepted` and `rejected`, meaning how many of that tool's proposals the user took or turned down.

```json
"tool_actions": {
  "edit_tool": { "accepted": 45, "rejected": 5 },
  "multi_edit_tool": { "accepted": 12, "rejected": 2 },
  "write_tool": { "accepted": 8, "rejected": 1 },
  "notebook_edit_tool": { "accepted": 3, "rejected": 0 }
}
```

These are counts, so compute a rate yourself: Edit here is 45 of 50, or 90%.